Halfway through upgrading a school-bus routing service to v3 of Claude's Java SDK, a developer changes the model-listing call but leaves the imports alone. The builder method that adds a beta still can't be found.

The imports are the cause. In the Java SDK for Claude API version `2026-10-21`, the builders of `ModelListParams` and `ModelRetrieveParams` in `com.anthropic.models.models` no longer have `betas` or `addBeta`. The methods on `client.beta().models()` take classes with identical names from another package, `com.anthropic.models.beta.models`. Both the params class and the page class come from there:

```java
import com.anthropic.models.beta.models.ModelListPage;
import com.anthropic.models.beta.models.ModelListParams;

ModelListPage page = client.beta().models().list(ModelListParams.builder()
    .addBeta(beta)
    .build());
```

The beta methods return `BetaModelInfo` where the non-beta ones return `ModelInfo`, so code that reads the results should use the new type.